**Q: Does a HIPAA or FERPA restriction with Anthropic change what Claude API OpenTelemetry tracing exports?**

It changes what destinations export, but not what the SDK emits. When an organization has a HIPAA or FERPA data-handling restriction with Anthropic, its destinations (the places the Claude API sends traces to) export metadata only. The destination's content mode doesn't override this, so selecting Full content, the mode that normally adds prompts and responses, won't bring them in. Three further items are omitted from those exports: `user.id`, the `custom_id` of batch requests, and refusal categories. Spans produced by the Anthropic SDK in your application fall outside the restriction, so each SDK client's own content mode still determines whether its spans include prompts and responses.